**Displaying a user's shared screen in a Zoom Video SDK React app**

To show a screen that a participant is sharing, a React app built on `@zoom/videosdk-react` first needs the list of users currently sharing, which `useScreenShareUsers()` supplies. Each user ID in that list is then passed as the `userId` prop to the component that renders the stream, inside its required container:

```tsx
const screenshareusers = useScreenShareUsers();

<ScreenShareContainerComponent>
  {screenshareusers.map(userId => (
    <ScreenSharePlayerComponent key={userId} userId={userId} />
  ))}
</ScreenShareContainerComponent>
```

The component that does this rendering is `ScreenSharePlayerComponent`.